**Writing "keep it simple" feels too vague for Claude Opus 4.6. Has Anthropic published something more concrete?**

Yes, Anthropic offers a sample prompt to minimize overengineering, a tendency of both Claude Opus 4.5 and Claude Opus 4.6. Its opening sets the general standard:

```text
Avoid over-engineering. Only make changes that are directly requested or clearly
necessary. Keep solutions simple and focused:
```

Rules in four areas follow:

- **Scope:** no features, refactoring, or "improvements" beyond the request.
- **Documentation:** no docstrings, comments, or type annotations on unchanged code.
- **Defensive coding:** no handling for scenarios that can't happen, with validation only at system boundaries.
- **Abstractions:** no helpers for one-time operations and no design for hypothetical future requirements.

Add this guidance if you're seeing extra files, unnecessary abstractions, or unrequested flexibility.